An engineer at a used-bicycle marketplace wrote a spreadsheet to predict what online price lookups would cost. He multiplied the fee by the number of links that came back, and he added a cushion for lookups that break. Both assumptions are wrong for the web search tool on the Claude API.

The billing unit is the search itself. One search counts as one use whether it returns many results or only a few. A search that fails with an error is not billed at all.

His spreadsheet should count searches that did not end in an error and price them at $10 USD per 1,000. If 1,000 searches complete and another 30 fail with errors, the search fee is $10 USD. The results still matter in a different column, since they count as input tokens at the model's standard rate.